The sync interval of a self-hosted Claude Managed Agents worker (beta memory store support) is a minimum gap between syncs, not a timer. The worker checks whether it has elapsed after each call to a tool running in your sandbox, for example `bash`, `read`, or a custom tool. The call need not involve memory at all. Because both sides must sync before one session's change reaches another running session, the delay has no fixed length.